File upload in Claude Code's Chrome integration lets Claude attach files from your machine to upload fields on a web page. Claude Code reads the file and sends its contents to the browser, which is why it works in both local and remote sessions. One upload can carry up to 10 MB of files in total. Permission rules that deny `Read` access to a file also block uploading it. Example prompt:

```text
Open the bug tracker at bugs.example.com, create a new issue,
and attach logs/session.log to it
```